**Q: Does web search work out of the box in Claude Desktop on Bedrock, Google Cloud, or Foundry?**

It varies by provider in Claude Desktop on 3P (the desktop app on a third-party provider). Google Cloud and Microsoft Foundry support native search, though on Google Cloud an organization policy turns it off by default, so you must allow it there first. Amazon Bedrock has no native search, so you add a search provider. That provider's host must be reachable through your firewall and proxy.

Test web search before rollout on each operating system and on each network your users work from, such as the office and home.